**Field guide: which Python client path does this Claude feature use?**

The Claude Python SDK has beta and non-beta paths, and two tool-related features land on opposite sides. This guide sorts the calls that are easy to confuse.

**Agent Skills on the Messages API: `client.messages.create(...)`.** An Agent Skill packages the instructions and files for a particular kind of task, and Claude loads it when the task is relevant. No beta header is involved. This request asks Claude Opus 5.6 for a three-slide deck:

```python
response = client.messages.create(
    model="claude-opus-5-6", max_tokens=16000,
    container={"skills": [{"type": "anthropic", "skill_id": "pptx", "version": "latest"}]},
    tools=[{"type": "code_execution_20260521", "name": "code_execution"}],
    messages=[{"role": "user", "content": "Create a 3-slide presentation on X"}],
)
```

**Listing skills: `GET /v1/skills`.** This endpoint reports which skills are available, and it needs no beta header either.

**Managed Agents: `client.beta.agents`, `sessions`, `environments`.** These belong to a separate surface. The deck request above creates no agent, session or environment. A developer who starts writing `client.beta.agents` in order to use a skill from the Messages API is on the wrong path.

**Mid-conversation tool changes: `client.beta.messages`.** This beta adds and removes tools between turns with `tool_addition` and `tool_removal` blocks on a system-role message. The SDKs put the types for those blocks on `client.beta.messages`. The request carries either `inline-tools-2026-09-15` or `mid-conversation-tool-changes-2026-07-01` as its beta header, and it needs a supporting model such as Claude Opus 5.6. Claude Sonnet 5 is not supported.

When a type for `tool_removal` seems to be missing, check whether the code is looking under `client.messages` when it should look under `client.beta.messages`.